A vineyard wants a short tasting note for each wine in its cellar list. The developer already has one working Claude request and would like to hand over all the wines at once, with a label on each one, without learning a second request format.

Message Batches, Claude Platform's batch processing feature, fits. In the Anthropic Python SDK, `client.messages.batches.create()` takes a `requests` array. Every item has two keys. `custom_id` is an identifier for that request. `params` holds the same parameters as a standard Messages API request, such as `model`, `max_tokens` and `messages`, so the existing request moves in unchanged.

```python
from anthropic import Anthropic

client = Anthropic()

client.messages.batches.create(
    requests=[
        {
            "custom_id": "riesling",
            "params": {
                "model": "claude-opus-5-6",
                "max_tokens": 1024,
                "messages": [{"role": "user", "content": "Tasting note: dry Riesling"}],
            },
        },
        {
            "custom_id": "merlot",
            "params": {
                "model": "claude-opus-5-6",
                "max_tokens": 1024,
                "messages": [{"role": "user", "content": "Tasting note: young Merlot"}],
            },
        },
    ]
)
```